**Q: I pushed our hook policy to every developer laptop, but it has no effect in Claude Desktop SSH sessions. Did I deploy it wrong?**

You deployed it to the wrong machine. In a Claude Desktop SSH session, Claude Code runs on the remote machine and reads that machine's managed settings, the Claude Code settings that an organization deploys through an MDM policy or a managed settings file. Set hook policy for SSH sessions there, not on users' computers.

Users' computers are the place for keys that control where sessions run, such as `sshHostAllowlist` and `disableDesktopLocalSessions`. If the remote machine has no managed settings file or MDM policy yet, include `parentSettingsBehavior` set to `"merge"`, or limits from Desktop's own policies can stop applying in Claude Code.